**When plan mode pays off in the Claude Agent SDK**

Plan mode, enabled with `permission_mode="plan"`, has a Claude Agent SDK agent write out an execution plan without taking action, and it suits complex tasks. Planning up front brings three benefits for such work: it reduces errors, it enables review and it improves coordination. After the planning phase ends, the plan also serves as a thread that the agent can follow throughout its execution.